**Why Claude can't see commits, pull requests, or issues in an added repository**

Suppose you add a repository to a Claude chat and ask what a recent pull request changed or which issues are still open. Claude has no view of that information, and the same holds for the commit history and the repository's metadata. The reason is the scope of Claude's GitHub integration, which retrieves only file names, file contents, and branch content from the repository you picked.